**Rollout checklist: versions and feature status in Claude Code**

Several Claude Code behaviors depend on the installed version or on a feature's status. Work through these checks before standardizing a team's setup.

- [ ] **Is everyone on v2.1.277 or later?** That version is required for Claude Code to read `AGENTS.md` directly. `AGENTS.md` is a markdown file of project instructions for AI coding agents, and Claude treats it as the project instructions when the repository has no `CLAUDE.md`. Some sessions can't read it, and in those it has to be imported from a `CLAUDE.md`.

- [ ] **Have you chosen which instruction files load?** The **Project instructions** setting in `/config` can be changed to make Claude read both `AGENTS.md` and `CLAUDE.md`, or `CLAUDE.md` alone.

- [ ] **Do people know their starting permission mode?** Auto mode is the permission mode in which a classifier model reviews actions instead of the user. From v2.1.283 onward it is the built-in starting mode for interactive terminal and VS Code sessions. On earlier versions it is the built-in starting mode only for Pro, Max, Ultra and Team plans.

- [ ] **Does any workflow rely on the advisor?** The advisor is a second, typically stronger model that Claude consults at key moments, such as before it commits to an approach. It is deprecated and turns off starting in January 2027.

- [ ] **Does anyone expect agent teams to be on?** They are experimental and disabled by default. Once enabled, a team lead coordinates multiple independent Claude Code sessions, called teammates. These message one another, and a user can interact with any of them directly.